Sofia is porting a cleanup job from Anthropic's direct API to her company's AWS setup. She swapped the host name, kept the line that passes an API key, and now wonders whether the login part carries over unchanged.

It changes. Anthropic's example for Archive Session Thread (Managed Agents beta) on Claude Platform on AWS uses AWS SigV4 request signing in place of a bearer API key. The service name is `aws-external-anthropic`, and these curl options replace the `Authorization` line:

```bash
--aws-sigv4 "aws:amz:$AWS_REGION:aws-external-anthropic" \
--user "$AWS_ACCESS_KEY_ID:$AWS_SECRET_ACCESS_KEY" \
-H "x-amz-security-token: $AWS_SESSION_TOKEN" \
-H "anthropic-workspace-id: $ANTHROPIC_AWS_WORKSPACE_ID"
```

The access key ID and secret go to `--user`, and the session token goes in the `x-amz-security-token` header. The last line names the workspace through the `anthropic-workspace-id` header. Sofia attaches these to a POST at `https://aws-external-anthropic.$AWS_REGION.api.aws/v1/sessions/$SESSION_ID/threads/$THREAD_ID/archive`, along with the `anthropic-version` and `anthropic-beta` headers.